Question 17 in the test set for a Claude-powered chemistry homework helper was marked wrong. The teacher who built it wants to open that case and read what the assistant said, but the report offers nothing to click.

Click-through in the claude-api skill's eval report depends on trace files, which are per-case transcripts of the full conversation. The runner (the script that runs each test case) saves each one as `traces/<id>_rep<k>.json`, where `<id>` identifies the case and `<k>` numbers the repetition. Each file is a JSON list of turns with `role` and `content`.

Every variant needs its own `traces/` folder, including `baseline` and each `v<N>` directory. Scores come from `results.jsonl`, so a variant without traces still shows its grades, but there is no click-through and the app's behaviour cannot be audited.